**Q: I opened a session with `claude attach <id>`. How do I get from there to the overview of all my sessions?**

Press `←` with nothing typed at the prompt, or run `/exit`. Either one detaches you from the Claude Code background session and takes you to agent view, the screen listing your background sessions.

The route you took in doesn't change this. Whether you attached from a row in agent view or ran this from your shell:

```bash
claude attach <id>
```

`←` and `/exit` both lead to agent view. The prompt has to be empty for `←` to detach, and the session keeps running after you leave. Agent view is in research preview, so shortcuts may evolve.